Two items in one Claude batch can hold the same edited conversation and finish differently. In both, a thinking block follows content that was changed after Claude wrote it, so the block fails the prefix check on a model with preserved thinking like `claude-opus-5-5`. The first item resolves as `errored`. The second escapes the "bound to a different conversation" 400 error: its invalid blocks are dropped or, on some models, can be let through. What separates them is `prefix_mismatch_behavior`, a beta setting under `thinking-binding-controls-2026-08-01`. The first Message Batches item set it to `"error"`, and the second left it unset.